**`shift_event_dates` and `dates_anchored_to`**

`shift_event_dates`, in `api/mock_ticketing.py` of the entertainment demo (ACME Tickets) in anthropics/commerce-agents, moves the fixture shows forward by whole weeks at boot. The shows are dated as of `dates_anchored_to`, a value in `catalog.json`. The pacing book and the order lines that name the shows move along with them, so the shows stay ahead of the clock.